**Converting a rule like `Bash(npm test)` for a Claude Code hook**

A permission rule such as `Bash(npm test)` is expressed as an object when a Claude Code `PermissionRequest` hook puts it in the `rules` array of a permission update entry. The result is `{ "toolName": "Bash", "ruleContent": "npm test" }`. A rule covering the entire tool, whether spelled `Bash` or `Bash(*)`, needs no specifier and reduces to `{ "toolName": "Bash" }`. The part before the parentheses goes in `toolName`, and the specifier inside them goes in `ruleContent`.